**Q: Checklist of what a supplier bid has to contain, per Claude for Manufacturing?**

A: The plugin's supplier-quote-request skill, in its bid-comparability reference, says to mandate eight items:

1. Unit price at each stated quantity, listed separately.
2. Tooling and NRE (non-recurring engineering), priced apart from the piece price.
3. Tooling ownership.
4. Lead time, split into first article and production and stated from a named event.
5. Minimum order quantity, which the reference notes frequently turns out to exceed the quantity quoted.
6. Currency, stated explicitly.
7. The price validity period.
8. Any exclusions or assumptions, listed rather than implied, because, in the reference's words, "This is where the surprises live."